**We'd like the prompt diff visible on a page, which the claude-api skill's lite eval report doesn't offer. Where's the guidance for adding that, and can it become the main report?**

It can't become the main report. A chart, an on-page diff or a dashboard that the lite report lacks is built as an extra page beside the deliverable, and `report.html` stays. The rules are in the skill's `shared/evals/report/SCHEMA.md`, under "Pages beyond `report.html`". You have to ask for such a page, since the skill's workflow doesn't offer one unprompted.

That same file is the field reference to consult when your eval results land in a different shape from what the report builders read. Writing a custom adapter for that shape is a feature of the full viewer (`build-report.mjs`), not of the lite builder.